**Memo after an acquisition: which of our four Claude accounts can be automated?**

The combined company now holds four Claude accounts. This memo records what the Admin API, Anthropic's programmatic interface for organization management, offers each one.

**The design studio's claude.ai Team plan.** The Admin API is not available to Team plan organizations, so this account is out of scope.

**A researcher's individual Claude Console account.** An individual account cannot create an Admin API key. It would first have to set up an organization at `platform.claude.com/settings/organization`.

**Engineering's Claude Console organization.** This one is eligible. A company that has a Console organization can use the Admin API with that organization.

**The parent company's Claude Enterprise organization.** It is also eligible, with a different credential and a different surface. The credential is an Enterprise Admin API key, which is created in claude.ai. The member, invite and organization info endpoints apply. The workspace, workspace member, API key, service account and federation endpoints that engineering uses in Console do not.

Enterprise gains endpoints that Console lacks:

- groups and custom-role reads
- Claude Academy enrollments
- the Spend Limits API and the Plugins API
- three beta offerings: the Claude Tag API, the project tag endpoints and the Claude Code Managed Settings API

Two further beta items are reachable from Enterprise. The Usage and Cost Analytics API takes a key with the `read:analytics` scope, so we should request that scope if finance wants reports. The IP allowlist endpoints are not exclusive to Enterprise, since Claude Console organizations can call them too.

**Recommendation.** Automate engineering's organization and the parent organization as two separate integrations, each with its own credential.